Mechanics at a bike shop describe repairs in conversation, and Claude turns them into tickets that must fit a schema. Occasionally the output never fits, and the shop's loop appends the bad reply to its history and carries on, trusting a later "not found" error to flag any trouble.

The loop uses message threads, a Messages API beta (header `message-threads-2026-08-12`) that stores the conversation server-side. A schema failure shows up as `stop_reason: "schema_enforcement_failed"`, or as an `error` event on a stream. The API might not store that response, although the SDK's thread helper can keep it.

Act on the failure when it appears, without waiting for a 404 `thread_not_found`. In a loop of your own that uses a schema or strict tools, leave the failed response out of your history. Then start a new thread without it, sending the remaining conversation, `system`, `tools` and `"thread": {"type": "create"}`.